**So my Claude Agent SDK app fans out to several subagents, and I get asked to approve the same kind of tool call again and again. It's wearing me out. Can I settle this once?**

The prompts multiply because each subagent may request permissions separately for its own tool calls. Two approaches avoid the repetition.

One is a `PreToolUse` hook, a callback that runs before a tool call, written to auto-approve the specific tools you are comfortable with. The other is to configure permission rules. Subagents inherit permission rules from the parent conversation, so rules configured there also cover the subagents you spawn.